A resource with `type: "memory_store"` gives a Claude Managed Agents (beta) session persistent memory that carries across sessions. Up to 8 memory stores can be attached to a single session. They are session resources alongside files and GitHub repositories, and resources are resolved when the session is created. In a self-hosted sandbox (`config: {type: "self_hosted"}`), memory stores behave differently than in a cloud environment.